A type checker starts complaining about a library-catalog service as soon as 1.x of the `anthropic` Python SDK is installed. The flagged lines annotate functions that receive Claude's HTTP-level reply, with headers and status, instead of just the parsed message.

Such replies come from the `.with_raw_response` accessor. In 0.x it returned `LegacyAPIResponse` on sync and async clients alike. In 1.x the class depends on the client: `APIResponse` for a sync client and `AsyncAPIResponse` for an async one. Imports and annotations of `anthropic._legacy_response.LegacyAPIResponse` change to match:

```python
# 0.x
from anthropic._legacy_response import LegacyAPIResponse

def record(r: LegacyAPIResponse): ...

# 1.x
import anthropic

def record(r: anthropic.APIResponse): ...
async def record_async(r: anthropic.AsyncAPIResponse): ...
```

The classes also read their bodies differently: `.text` becomes `.text()`, `.content` becomes `.read()`, and body reads on `AsyncAPIResponse` are awaited.